`gcloud services enable` accepts both service names that Claude Models on Google Cloud (Anthropic managed) requires in a single call:

```bash
gcloud services enable claude.googleapis.com \
  anthropic-managed-claude.cloudpartnerservices.goog \
  --project=my-project-id
```

Put your own project ID in place of `my-project-id`. You do this once for each project, and **APIs & Services** in the Google Cloud console is an alternative to the command line. To confirm the result, run the command below and check that both names are listed:

```bash
gcloud services list --enabled --project=my-project-id
```